**Q: My `drive.py` run against the computer-use-demo finished and `chat.txt` looks fine. Reading that file is enough to confirm the right tools were sent, isn't it?**

No. The `verify` skill in Anthropic's claude-quickstarts repository says to check `tools`, `anthropic-beta` and the `tool_use` / `tool_result` blocks in the exchange files rather than trusting the chat rendering. The Playwright script writes one `exchange-NN.txt` file per API round trip into the output directory, and those are the files to inspect. `chat.txt` holds the rendered conversation, including `Tool Use: <name>` lines and any error box with its traceback. The directory also gets full-page screenshots, such as `02-chat.png` and `04-http-logs-expanded.png`.